An events agency runs a wedding seating planner on Azure and expects to launch sister apps soon. To avoid future setup, its developer considers putting a wildcard in the field that matches the caller's ID, so that new apps are accepted automatically.

That field is `subject_prefix` on a Workload Identity Federation rule, the record that decides which Microsoft Entra tokens Anthropic exchanges for Claude API access. For an Azure managed identity, a `subject_prefix` holding the full 36-character object ID is equivalent to an exact match on `claims.oid`. The Claude Console wizard sets both.

A wildcard or partial-GUID `subject_prefix` must never be used, because such a rule authorizes every managed identity and service principal in the tenant, far beyond the planned sister apps. The developer keeps the complete object ID in the seating planner's rule and creates a separate rule for each new managed identity at launch.